Results from improving a Claude app against an eval can be read at two levels: by the version tried, and by the individual eval case. The version level comes first, as a table in which each variant has a row. The case level comes second, as a table in which each case has a row. This order is the layout of an extra hillclimb results page, the static HTML page that a hillclimb (round-by-round improvement) may add beyond `report.html`.